**My understanding is that the Razorpay plugin is pitched as making Claude a kind of merchant dashboard. Is that right?**

Yes. The Razorpay listing in the Claude marketplace says the plugin transforms Claude into "your intelligent merchant dashboard that retrieves real-time business insights." It attaches two benefits to that description: helping merchants understand payment trends, and helping them reconcile transactions faster, with less friction. These are the listing's own claims about the plugin. The dashboard idea also appears in the listing's tagline, "Turn Claude into your Razorpay Dashboard Assistant," and in its promise of access to Razorpay merchant data directly from Claude.